**Reference: the ten tools of the Interactive Brokers (IBKR) integration for Claude**

The Interactive Brokers (IBKR) integration, listed in the Claude marketplace, provides ten tools. The marketplace gives them by name, in alphabetical order:

```
get_account_balances
get_account_positions
get_account_summary
get_order_instructions
get_orders
get_portfolio_allocation
get_price_history
get_price_snapshot
get_trades
search_contracts
```

Nine of the names begin with `get_`, and the exception is `search_contracts`. Three share the prefix `get_account_` (balances, positions and summary), two share `get_price_` (history and snapshot), and two mention orders: `get_orders` and `get_order_instructions`. The remaining `get_` tools are `get_portfolio_allocation` and `get_trades`.

These names echo what the listing says users can do once an Interactive Brokers account is connected. They can ask Claude about positions, balances, P&L (profit and loss), allocations and open orders, and they can request real-time quotes as well as historical market data. Users make those requests in natural language, which is how the listing, whose tagline reads "Trade, invest, analyze, and manage global markets," describes managing a portfolio with Claude.

On trading, the listing states that Claude never submits orders directly to the market. What Claude can do when prompted is draft trade instructions, which go to the user's IBKR account so that the user can review and approve them.